A shared CMEK key is a customer-managed encryption key used by more than one Anthropic organization. With CMEK, your own key wraps the data keys that encrypt stored data, and an organization ID on the key ties it to an organization. On Claude Platform and Claude Enterprise, a key shared this way carries the ID of every organization using it. Depending on the key management service, an ID is recorded in a key policy condition, a label, or a tag.